**How does Anthropic's sample shopping agent divide up its instructions?**

In the `anthropics/commerce-agents` reference implementation, as described in Anthropic's September 2, 2026 commerce agents guide, the shopping agent's system prompt holds grounding, cart and checkout semantics, presentation rules, and product search. Search sits in the prompt because nearly every session touches it.

Five skills, which are instructions that load into the main agent, cover the rest:

- `search-discovery`
- `purchase-research`
- `planning-goals`
- `customer-care`
- `memory-personalization`

The guide describes these skills as carrying the long tail of features. The split follows its rule of placing instructions by how often the agent needs them.